**Looking for chats in the wrong place**

A furniture maker's new developer gets two errands on his first day: locate the projects where designers brainstorm with Claude in claude.ai, and locate the API key that the product-description generator uses. He searches one organization for both and finds only half.

The two things sit in different kinds of Claude organization. A Claude Enterprise organization holds members, chats, projects, and files, so the designers' projects are there. A Claude Console organization holds members, service accounts (identities for programs), Developer API keys, and workspaces, so the generator's key is there.

Workspaces form one more layer inside the Claude Console organization. The default workspace holds files, batches, and limits. Other workspaces hold files, batches, and limits too, and they also have members.